Grant writers at a community theatre swap budget drafts in and out while working with an assistant. At present the app deletes the conversation and starts a fresh one whenever the set of attachments changes.

Claude Managed Agents can change attachments on a session that already exists. The Ruby SDK groups these calls in the beta namespace `client.beta.sessions.resources`, where a resource is something attached to a session, such as an uploaded file. `add` attaches another file, `list` shows the session's resources, and `delete` detaches one.

```ruby
resource = client.beta.sessions.resources.add(
  session.id,
  type: "file",
  file_id: file.id
)

listed = client.beta.sessions.resources.list(session.id)

client.beta.sessions.resources.delete(resource.id, session_id: session.id)
```

Argument order differs between them. `add` and `list` take the session ID first, whereas `delete` takes the resource ID first and receives the session as the `session_id:` keyword.